# Troubleshooting AI Use in Creative Practice

These entries match common situations to the pitfalls and advice in Claude Academy's AI Fluency for Creative Work course.

**Situation: you have opened an AI tool and cannot say what you hope to get from it.**
The course names this as the immediate pitfall of AI use in creative practice: reaching for AI when you do not know what you want. Step away from the tool and return to Problem Awareness, the opening step of Delegation (the course's term for deciding what to hand to AI). Problem Awareness asks you to be clear on the problem you are really solving before a tool enters the picture.

**Situation: an AI-assisted piece is finished, and you are about to accept it without review.**
Hold it up against your own standards first. The course's advice for delegated work is to check the finished result against the standards you set for your work.

**Situation: each project seems fine, and you want to know what risks build up over time.**
Two pitfalls are classed as long-term in the course: convergence and skill atrophy. They sit on a different timescale from the immediate pitfall, so a creative practitioner who has learned to arrive with a clear goal still has these two to watch.

**Telling the pitfalls apart.**
A songwriter who prompts an AI tool with no idea of the song she is after has met the immediate pitfall today. Convergence and skill atrophy are the ones to keep in view across a longer stretch of practice.